**How a `PreToolUse` rejection short-circuits the Agent SDK loop**

Hooks in the Claude Agent SDK, the callbacks fired at specific points of the agent loop, can do more than observe: they can short-circuit the loop. `PreToolUse`, which fires before a tool executes, is the standard case. When a `PreToolUse` hook rejects a tool call, the SDK does not execute that call. Claude receives the rejection message instead of the tool's result. The event is available in both Python and TypeScript.